Emre sells handmade rugs, and his ads are spoken in Turkish. One video is on his laptop and another is hosted online, and both need on-screen words.

`quickdesign video subtitle` in the QuickDesign CLI defaults to English (`en`), so `--language` must be specified for non-English content. It accepts any 2-letter or 3-letter ISO language code, and common ones include `tr`, `es`, `fr`, `de`, `ja` and `ko`. For the file on the laptop:

```bash
quickdesign video subtitle ./final.mp4 \
  --style minimal \
  --language tr \
  -o ./final-tr-subbed.mp4 --wait
```

The two videos differ in how their length is found. Duration is auto-detected with the `ffprobe` tool for local files, so that command needs nothing more. For the remote URL, Emre has to pass `--duration-seconds <n>` explicitly along with `--language tr`.